**Is skill sharing in Claude turned on out of the box, or do I have to switch it on?**

We're on a Team plan and I just got owner access. I assumed everything sharing-related started disabled.

The Skill sharing toggle is on by default for Team plans, and also for Enterprise plans that haven't set a skills preference. Skills are packages of specialized knowledge and workflows that extend what Claude can do.

One exception applies: organizations with HIPAA readiness or other regulated configurations start with skill sharing off, and an admin can enable it.

Check the two related toggles as well. Share with organization and Share with groups are off by default, and an owner manages these sharing toggles in Organization settings > Skills.